To begin building a feature such as OAuth user authentication with a guided workflow, a user types a slash command and then describes the goal, as in `/feature-dev Add user authentication with OAuth`. Someone who prefers to start without a description can enter just `/feature-dev`. Both forms invoke the Claude marketplace plugin Feature Dev.